Tool definitions that an application sends often, a large context, background material, and system instructions share one trait: they stay the same from request to request. Putting such material at the start of a Claude prompt prepares it for prompt caching, the feature enabled with `cache_control` in the Messages API that resumes from a stored prefix. The layout is not a one-time decision, since developers are advised to review how often requests hit the cache and revise the approach when needed.